The "next" skill belongs to the Patchstack plugin for Claude, a marketplace plugin that connects JS/Node projects to Patchstack. It says where the project's Patchstack setup stands and names the one thing to do now. The skill is meant for use after Patchstack setup, for example when the person says "done", "next" or "what now?".